Helen manages a product team and keeps hearing her engineers propose a Zoom library. She wants a plain account of what it would do for them. The Rivet SDK skill in the partner-built Zoom plugin for Claude describes Zoom Rivet as an orchestration layer, a description it confirmed by validating Zoom's sample repositories. The skill names three things that layer provides:

1. Typed endpoint wrappers for API operations, which cover the calls an app makes to Zoom.
2. Webhook consumer methods for events, which cover the notifications an app receives.
3. OAuth helper behavior embedded in the client lifecycle, so authorization help is part of how a client is created and started.

With that list, Helen can ask her engineers which of the three their project needs. One caution from the same skill applies: User OAuth behavior in Rivet depends on which receiver is chosen.